**Q:** Should my client have recovery logic for when an advisor consultation errors out? I run long backend tasks on Claude Managed Agents and I'd hate for one bad consultation to kill the whole turn.

**A:** A failed consultation never fails the agent's turn. In Managed Agents (beta), each consultation with the advisor model runs in its own platform-spawned thread named `anthropic.advisor`. If it fails, the agent receives a generic notice and continues.

You get the same outcome when you abandon a consultation deliberately: send a `user.interrupt` carrying the advisor thread's `session_thread_id`, and the agent carries on after the notice. Be sure to include that ID. A session-level `user.interrupt` during a consultation halts every thread, the primary included, and terminates the advisor thread with no advice delivered.